**I pre-warm with top-level automatic caching, but real requests never hit the entry. What's wrong?**

The breakpoint is in the wrong place. A pre-warm is a `max_tokens: 0` Claude API request that includes a placeholder user message. Top-level automatic caching keys the cache to that placeholder, which your real requests don't contain. The marker shouldn't go on the placeholder message by hand either.

Set `cache_control` on the last block that the pre-warm shares with the real request, meaning the system prompt or the tool definitions:

```json
"system": [
  {"type": "text", "text": "<large shared prompt>", "cache_control": {"type": "ephemeral"}}
]
```

Tools render before the system prompt, so a marker on the last system block caches both together.